Tom runs a small web agency and has never customized a developer tool. He would like Claude Code in the Claude desktop app to carry his agency's look, but he does not know where to begin or in what order to do things.

Modify Your Claude Code Desktop by MakeBox, a Claude marketplace plugin for restyling Claude Code in the desktop app, includes an item named `personalize` for this situation. It guides a person step by step through the plugin. The walkthrough starts with connecting the computer, goes on to choosing a ready design, and covers building one's own theme, moving background and buttons. Tom can follow it from the first step instead of working out the sequence himself. The plugin's listing shows one other included item, `register.tsx`.